**Q: Am I right that the date on a "watch" entry in gap-tracker.yaml isn't a compliance deadline?**

Yes. In the gap-surfacer skill of the regulatory-legal plugin in Anthropic's claude-for-legal repository, `gap_type` `watch` marks a forward-looking item: an ANPR (advance notice of proposed rulemaking), an RFI (request for information) or a proposed rule that is not yet final. It carries no compliance obligation today, and policy work waits for the final rule.

Its `due` field holds a revisit date, typically the expected date of the NPRM (notice of proposed rulemaking) or a one-year horizon. A `watch` entry gets no auto-reminder. It is re-evaluated when an NPRM drops or when the revisit date arrives.